To bring a replacement Helm install up to the size of the one it replaced, wait until the rest of the certificate option change on the MCP tunnel in Claude Enterprise is done. That means the old install is gone and any removed hosts have been added again. Nothing requires this final adjustment. If you want it, match the old install's number in the new install's `gateway.replicaCount` and apply the change.